Paying more per solved task in exchange for solving more tasks is what two Claude upgrades delivered on SWE-bench Pro coding problems. Those two were Claude Opus 4.8 to Claude Opus 5 and Claude Fable 5.1 to Claude Fable 5.2, the latter at `high` effort (effort sets how much a model thinks, calls tools, and checks itself). Most other same-family upgrades in Anthropic's coding tests lowered that cost, and none solved fewer tasks. The coding pattern did not carry over to a research benchmark, where Claude Fable 5.2 undercut Claude Fable 5.1 on per-task cost at every effort level but lost score.